**I'd like just one Claude Science chat to use my Windows PC's GPU. Where's the per-chat toggle?**

The setting covers the whole PC. In the Claude desktop app, open a chat that uses your PC, select **Compute**, select your PC, then turn on **Run directly on this PC**. It applies to all your Claude Science chats on that PC.

Code can then use your GPU and installed software, but your files are less protected than in the default virtual machine. Malicious code could reach them, and code can permanently delete files in folders you add.

You need app version 19.28495 or later and Windows 11 24H2 or later with the November 2026 update. Arm PCs need the Arm version, 19.39161 or later, and Windows 11 26H1 isn't supported there yet. On Team and Enterprise plans, an Owner must allow it.